**Sonatype Guide plugin for Claude Code: which credential, and where does it go?**

The credential is an API token, and it comes from guide.sonatype.com. You supply it by setting an environment variable named `SONATYPE_GUIDE_TOKEN`. The plugin uses that token to authenticate when it connects to Sonatype's hosted MCP server, the service that provides access to Sonatype's component database. Setting the token is one of two setup steps, the other being installation of the plugin itself. Once both are done, you can prompt Claude Code to scan dependencies for known vulnerabilities or to recommend a secure version of a package.